After making a Claude plugin, such as one whose skill holds your team's process for a weekly report, you may want colleagues to use it too. On a Team or Enterprise plan there are two options inside the organization. To reach particular individuals, share the plugin with those specific people. To offer it at the organization level, publish it to your organization.